Before rewriting the onboarding guide for a design agency, Hannah wants to know whether staff get into Claude with their Google, Apple or Microsoft accounts. Her survey drew six replies.

The Claude Compliance API has a direct record. A `social_login_succeeded` activity means that a user successfully signed in with a social identity provider, which is one of Google, Apple or Microsoft. She can request only those activities:

```
GET /v1/compliance/activities?activity_types[]=social_login_succeeded
```

The `provider` field on each one is `"apple"`, `"google"`, `"microsoft"` or `"unspecified"`, so tallying that field gives her the breakdown, with a fourth bucket for `"unspecified"`. Some sign-in activities apply to several organizations and are copied to each. A key restricted to one organization returns that organization's copies, and a key for the parent organization never returns copies.